**An alert bot that shows GUIDs instead of words**

A retail chain's developer built a bot that posts a note when staff upload a classified file to claude.ai. It reads upload events from the Activity Feed, and the notes show a long identifier where she expected a readable word like Confidential.

The readable text is `label_name`, the label name stored in the file. It's an optional part of each entry in `purview_sensitivity_labels.labels`, where the Compliance API reports Microsoft Purview sensitivity labels (MIP labels) in beta for Claude Enterprise organizations. File metadata and chat messages can return `label_name`; the Activity Feed doesn't.

For a file in a chat, the bot can look for the name through Get file metadata or the `files` entries of Get chat messages. It may still be missing: files uploaded before December 9, 2026, have no `label_name`, and some newer files don't store one. In those cases the bot falls back to `label_id`, which every entry has.